Three people at a small landscaping company have started using AI, each in a different way. The owner, Anil, has tried to set ground rules with a sticky note on the office monitor and a few remarks in the group chat. He wants something more considered and is looking for training that addresses rules for staff as well as daily use.

Claude Academy's course AI Fluency for Small Businesses fits, because it includes guidance on AI use policies. The same course applies the 4D Framework and its loops to research, business data and everyday workflows, so Anil gets the policy material and the practical applications in one place. The policy guidance is also among the topics revisited in the course's final quiz, which has 7 questions and a passing score of 80% or higher.